**Python Implementation Guide in mcp-builder**

The Python Implementation Guide is a reference file of the mcp-builder skill in Anthropic's anthropics/skills GitHub repository. Described as a complete Python/FastMCP guide, it is loaded during Phase 2, when the MCP (Model Context Protocol) server is implemented. Its contents are server initialization patterns, Pydantic model examples, tool registration with `@mcp.tool`, complete working examples and a quality checklist.